**How many progress updates a tool call gets**

Progress updates are short notes in `thinking` blocks that supported Claude models, such as `claude-opus-5-5` and `claude-sonnet-5-6`, write before tool calls. They are a Claude API beta feature. Each tool call has at most 1 update before it, and the model can skip any of them. Updates appear with or without interleaved thinking, and a single response can have both.